An open decision on whether to comment on a proposed rule starts as an entry marked "undecided" in `~/.claude/plugins/config/claude-for-legal/regulatory-legal/comment-tracker.yaml`, assigned to the default comment decision owner named in the plugin's CLAUDE.md. That entry is created only when CLAUDE.md has comment tracking enabled. Either way, the comment deadline, which arrives as structured data from the Federal Register API, appears in the output for every NPRM (proposed rule) ranked above "skip". Anthropic's reg-feed-watcher skill, in the claude-for-legal repository's regulatory-legal plugin, handles this.